**Q: I'm new to making decks in Claude. Will the layout fall apart when I export, and am I stuck editing at my desk?**

Anthropic addressed both points on October 8, 2026, when it took Claude Docs, Slides, and Design out of beta. It says PowerPoint and PDF downloads keep your formatting and look like what you made in Claude's editor. Decks also go straight to Google Slides as editable files, so you can continue changing them there. As for working away from your desk, you can change a doc, deck, or design on your phone in the Claude mobile app.